A headless first start of Claude Code, meaning a first run with `-p` or through the Agent SDK, handles newly fetched plugins differently since version 2.1.335 (December 3, 2026). That release changed things so that plugins fetched during such a start may not load right away. They may have to wait for a later start or for an SDK reload.